**Why a path-based deny rule can have no effect in Claude Code**

Suppose Grep keeps searching `docs` even though a deny rule names that folder. The likely cause is the tool name in the rule. When Claude Code decides whether a file may be read, searched or edited, the path rules it consults are `Read(path)` and `Edit(path)`. Five other tools, `Glob`, `Grep`, `Write`, `NotebookEdit` and the legacy `MultiEdit`, can be written with a path other than `*`, and Claude Code accepts the rule without matching anything against it. `Grep(docs/**)` is one of these rules, so it blocks nothing.